`claude_artifact_published` in the Claude Compliance API (`GET /v1/compliance/activities`) records that a new version of an artifact was published. For an artifact created in a chat, this is the action that made it publicly viewable. For an artifact created outside a chat, it is recorded when the artifact is saved, including saves of private artifacts and, for some artifacts, edits to stored content that make no new version. Those edits, and automatic saves made while a person keeps editing, may be recorded periodically for that person rather than once per save.